Each night a restaurant group reorders produce on a supplier's website. The developer's script clicks fixed screen positions, and she would rather have an agent that can locate the quantity box, fill it in and read the order summary as text.

With the browser use tool in the Claude API, her application drives a browser it controls and returns screenshots or page state. Claude calls page-aware member tools (the individual tools within the toolset) such as `read_page`, `find`, `form_input` and `get_page_text`, alongside clicks and typing. That lets Claude act on element references in addition to pixel coordinates, so the quantity box can be addressed as a page element.

```json
{
  "tools": [{ "type": "browser_toolset_20260801" }]
}
```

The entry takes no `name`, and its `configs` field turns individual member tools off.